The use-case-triage skill of the ai-governance-legal plugin (anthropics/claude-for-legal) limits the Reasoning field of its output to 1-3 sentences and ties the content to the classification of the AI use case. For an approved use case, the reasoning says what makes it safe. For a conditional one, it identifies what creates the risk that the conditions are managing. For one that is not approved, it states what red line or policy position applies.